**When I type a slash in Claude Docs a menu pops up. Do I have to click an item, or can I pick one from the keyboard?**

No click is needed. That's the insert menu, and you can keep typing to filter it. Use the Down and Up arrows to move through the items, then press Return (Enter on Windows) or Tab to choose one. Escape dismisses the menu.

Two other lists use the same keys: the mention list, which opens with @, and the emoji list, which opens with a colon (:). In all three, typing filters, the arrows move, Return or Tab chooses, and Escape dismisses.